TTFT is better when it is lower. The abbreviation stands for time to first token, the time a language model like Claude takes to generate the first token (smallest unit) of output after it receives a prompt. A lower value indicates that the model can begin its response faster, providing a more seamless and engaging user experience. Model size, hardware capabilities, network conditions, and the complexity of the prompt are factors that can influence it.